**`Too many messages to this session just now`**

Claude Code gives this refusal when Claude sends a rapid burst of cross-session messages to one of your sessions on the same machine and the burst reaches what that session's inbox accepts. The refused message isn't delivered. It appears in the sending session's tool result:

```text
Failed to send to api-worker: Too many messages to this session just now: 30 were sent recently and more would be dropped by its rate limit, so this one was not sent. Batch what remains into one message, or wait a little before sending more.
```

Usually you do nothing, since Claude batches the remainder or waits. If you prompted the burst, ask Claude to combine what's left into a single message.